Halfway through setting up an issue-tracker bot, a freelance developer wonders where she is supposed to find the IDs of the agent and its sandbox, and which settings file they belong in. In the Linear × Claude Managed Agents bridge quickstart from anthropics/claude-quickstarts, which relays Linear @mentions to a Claude agent, she does not have to copy them at all.

She signs in to Anthropic with the `ant` command-line tool, or exports `ANTHROPIC_API_KEY` instead, and then applies the definitions:

```bash
ant auth login
ant apply agents environments
```

The second command creates both the agent and its environment and writes their IDs to a file called `claude-lock.json`. The bridge reads that lockfile when it starts, so there is nothing to paste into `.env` for those two IDs.